The pip-only install is the second option in the scvi-tools environment reference of Anthropic's Bio-Research plugin. It uses Python's `venv` module to create a virtual environment called `scvi-env`, activates it with a command that differs between Linux/Mac and Windows, and then installs two packages, scvi-tools and scanpy.

```bash
python -m venv scvi-env
source scvi-env/bin/activate  # Linux/Mac
# scvi-env\Scripts\activate   # Windows

pip install scvi-tools scanpy
```